Hana, a freelance developer, wants one script to react before her session moves to either of two models, and she has been duplicating the same configuration block for each. In Claude Code v2.1.251 or later, a PreModelSwitch hook runs before a requested model switch is applied, and its matcher selects the target models it applies to. The matcher takes three forms:

* An exact name: `claude-opus-4-6`
* A list separated by `|`: `claude-opus-4-6|claude-opus-5`
* A regular expression: `.*opus.*`

The list form collapses Hana's two blocks into one:

```json
"matcher": "claude-opus-4-6|claude-opus-5"
```

If she would rather cover any model with `opus` in its name, the regular expression does that. Each form is compared with the target's canonical name. When no canonical name can be determined, all PreModelSwitch hooks run, so a blocking script should still check `to_model` in its input.